An item listed but never used breaks the rule, and so does an item that a lesson phase or an extension calls for but the Materials list omits. Readings have their own condition: the text is printed in the package of lesson documents, or its exact title is given. This two-way match between Materials and lesson is a document integrity requirement of `k12-lesson-plan-creation`, the Claude for Teachers skill that builds lesson plans.